Amazon Bedrock and Amazon Bedrock (bedrock-runtime) share one exclusion for Resumable Messages: neither makes the feature available in AWS GovCloud. Resumable Messages are a Messages API beta in which a long Claude response pauses, returns a resumption token and continues in a later request. Outside GovCloud, each offering supports the beta for its own list of models, and bedrock-runtime does so through InvokeModel only, not Converse.